# Two files compared: the shared company profile and the legal-builder-hub configuration

The cold-start interview of legal-builder-hub, a plugin in Anthropic's anthropics/claude-for-legal repository, works with two files that have different audiences.

**The shared company profile** lives at `~/.claude/plugins/config/claude-for-legal/company-profile.md` and is read by the other legal plugins too. It holds the practice setting, company name, industry, what the company sells, size, jurisdictions, regulators, risk appetite and escalation names. None of these should be asked again once the profile exists.

If the file is found, Claude reads it and shows this line with the brackets filled in: "You're [name], [practice setting], at [company], [industry], operating in [jurisdictions]. Right? (Or say 'update' to change the shared profile.)" A confirmation sends the interview directly to the plugin-specific questions. If the file is absent, Claude asks the company questions, writes the answers following `references/company-profile-template.md` in the plugin root, and tells the user that the other legal plugins will read the profile and skip those questions.

**The plugin's own configuration** lives at `~/.claude/plugins/config/claude-for-legal/legal-builder-hub/CLAUDE.md`. The interview writes it with `## Who's using this`, `## Available integrations`, the practice profile and the installed list, creating parent directories as needed. Its structure follows a separate template, `${CLAUDE_PLUGIN_ROOT}/CLAUDE.md`.

The dividing line runs between company questions and plugin-specific ones. The skill names playbook positions, review framework, house style and supervision model as examples of questions that stay per-plugin and do not belong in the shared profile.